**Q: Our team uses Claude Code with an Anthropic API key from the Console, not a claude.ai login. What are we missing?**

Authenticating Claude Code through the Anthropic Console costs you every feature that requires a Claude subscription, meaning one that depends on a claude.ai sign-in on Pro, Max, Ultra, Team, or Enterprise. The CLI capabilities that vary from provider to provider are all available to Console users, with one catch: fast mode with Claude Opus 5 requires provisioned access.

Desktop is a partial case. With Console authentication it is supported through Claude Desktop on 3P with the Claude API.

All of this applies whether you authenticate with an Anthropic API key or sign in to a Console account without one, since both count as Anthropic Console authentication.